When claude.ai hides the **API** page in **Organization settings**, or offers no compliance scopes for a new key, look at enablement and at your role. The organization may not have the Compliance API enabled yet. Otherwise, your role lacks the right to issue the credential: in claude.ai, creating a Compliance Access Key is open to the organization's primary owner or an organization owner.